**The messages endpoint as a source of current session tags**

`GET /v1/compliance/apps/sessions/remote/{session_id}/messages`, the Claude Compliance API's transcript endpoint for Claude Enterprise remote sessions, includes a `session` object, and `session.tags` holds that session's current tags. The same object always has `claude_project_id` set to `null`, even for a session in a project. Since project membership is one cause of an empty `{}`, check it on the list endpoint, `GET /v1/compliance/apps/sessions/remote`.

```bash
curl --fail-with-body -sS \
  "https://api.anthropic.com/v1/compliance/apps/sessions/remote/cse_01WpQrStUvXyZaBcDeFgHjK6/messages" \
  -H "x-api-key: $ANTHROPIC_COMPLIANCE_ACCESS_KEY" \
  -H "anthropic-version: 2026-10-21"
```